**Q: I'm new to business development. What do Anthropic's own reps actually use Claude for?**

John Albert, a business development rep at Anthropic, described how his team uses Claude to run inbound and outbound at scale. He named three kinds of work. The team uses Claude to research account books, which are the sets of accounts that reps handle. It also has Claude draft replies to customers. The third use is addressing ad-hoc requests, the one-off asks that previously queued behind data teams. His account appears in the Anthropic article "How Anthropic's business development team uses Claude to run inbound and outbound at scale."